For direct calls to Claude's Messages API in another language, the Client SDKs are the right tool. A Swift developer looking for a general-purpose Messages API client will not find one in the package that exposes types such as `AuthMode`, `ClaudeModel`, `ClaudeLanguageModel`, `ClaudeServerTool`, and `ClaudeServerToolActivity`. These types configure, or report on, a provider for Apple's Foundation Models framework, and they belong to the beta package Claude for Foundation Models.